Seeing an MCP tool's server-side work inside the same trace as the Claude API's spans requires a parent for your server's OpenTelemetry spans. The API supplies one to servers connected with either MCP connector, Messages API or Managed Agents. In requests such as `tools/call`, read the W3C `traceparent` from `params._meta`. For `tools/call` specifically, that value refers to the API's MCP client span.